`console.timezone` takes an IANA time zone and applies it to two things in self-hosted Claude Managed Agents: the daily check run by risk detection, the feature that flags risky agent sessions, and the times shown in emails. Its default is `UTC`, and its environment variable is `CMA_CONSOLE__TIMEZONE` (Docker Compose and Kubernetes use the settings file instead). The first check starts when an administrator turns on risk detection. After that, the check runs daily, at 6:00 AM UTC by default, and one check runs at a time.